**Will the customer be able to check what they're agreeing to link?**

*A cautious admin asked how they'd know our Verification Portal link is for the right profile and the right organization. What do I tell them?*

They can review the details before accepting. Once the end customer logs in through the enrollment link, Anthropic's Verification Portal shows the name of your Anthropic organization and the user profile's ID.

These appear on a card titled **Link your partner profile**, which also lists the customer's own organization and when the invitation expires. **Link profile** accepts, and **Skip for now** continues into the portal without linking. Both your organization's name and the profile ID become visible to the customer, so telling them those values beforehand lets them compare.